Referring more new users to Claude raised a participant's odds of winning four months of Max plan access, but only up to a cap of 100 entries. Each entry came from a unique new user who joined through the participant's link and sent Claude a message. Entries kept accumulating for the full 10 days that the promotion lasted. Anthropic applied this cumulative, capped count in the Claude 4 Invite Contest.